# Decision guide: turn Claude off in a Slack channel, or remove the channel?

The Claude Tag API (beta, for organizations on a Claude Enterprise plan) offers two actions that look alike and have very different results.

**Turn Claude off when the goal is to keep it out.** Change the channel's `enabled` setting to `false`. Removal is the wrong tool for this goal: a channel that has been removed falls back to its workspace's settings, and those settings may switch Claude on again. For a channel shared across Enterprise Grid workspaces, keeping Claude out takes other controls.

**Remove the channel only when you want its Claude Tag data gone for good.** Removal is permanent. It erases the channel's settings, bundle attachments (bundles give a channel tools, credentials and network access), sessions, transcripts, memory, routines and artifacts in Claude Tag. The Slack channel itself isn't changed.

Removal takes two requests, in this order. `CHANNEL_ID` is the channel's Claude Tag `id`, which starts with `slch_`.

```bash
# 1. Turn Claude off
curl -X POST \
  "https://api.anthropic.com/v1/organizations/claude_tag/slack_channels/$CHANNEL_ID" \
  -H "content-type: application/json" \
  -H "x-api-key: $ANTHROPIC_API_KEY" \
  -H "anthropic-version: 2026-10-21" \
  -H "anthropic-beta: experimental-claude-tag-2026-10-21" \
  -d '{"settings": {"enabled": false}}'

# 2. Remove the channel (irreversible)
curl -X DELETE \
  "https://api.anthropic.com/v1/organizations/claude_tag/slack_channels/$CHANNEL_ID" \
  -H "x-api-key: $ANTHROPIC_API_KEY" \
  -H "anthropic-version: 2026-10-21" \
  -H "anthropic-beta: experimental-claude-tag-2026-10-21"
```

If the `DELETE` returns the error code `slack_channel_enabled`, set `enabled` to `false` and then try again.

| Your goal | Action |
| :- | :- |
| Claude stays out of the channel | Request 1 only |
| The channel's Claude Tag data is deleted, and the workspace's settings apply again | Request 1, then request 2 |